**Design note: shutting down cleanly with async tool calls in flight (Claude API)**

Our service stores conversations and resumes them later. Some include async tool calls, whose latest result says `running` until a final one is sent. The Claude API lets such a call stay open indefinitely, but a resumed conversation could leave Claude waiting on a result that no process will produce. At shutdown we therefore close each call whose true outcome we can no longer send.

**Two separate actions.** Our code stops the job itself, because a `failed` result merely lets Claude know that the call is over. It then records that result, with `content` in this order: job ID, unsent output, and `This tool call was stopped before it finished. Its outcome is unknown.`

**No network call at shutdown.** We only edit the stored `messages`. The result takes effect the next time the conversation is sent. The exception is a cancel of one job in a conversation that carries on, where the result travels in the next request.

**Editing rules.** When Claude has responded since the call's last result, we add the `failed` result. When it has not, we replace the last result, carrying over any output from a progress update (a later running result). A `tool_use` block left unanswered in the last response gets its result in the same message. For a held call to the `wait` tool, which Claude uses to pause for results, we answer `A result arrived.`

**Message threads.** Replacement is not possible in place on a message thread, where earlier messages cannot be changed by later requests. For those conversations we edit our copy and replay it in a new thread.